"Restrict verified-domain connectors to your enterprise" works in a single direction. On the Claude Enterprise plan, it blocks Claude accounts outside the organization from connecting supported services with an email address on a verified domain. It places no limit on the reverse case: members of the Enterprise can still connect services for personal use, such as a personal Gmail account, to their Enterprise Claude account.